**Can I get per-org copies of logins from the Compliance API Activity Feed with our parent key, so I don't need a key per org?**

You can't. Copies, the per-organization duplicates of sign-ins, sign-outs, failed sign-ins and security setting changes, come back only to a key restricted to one organization, and that key gets its own organization's copies. A parent organization key returns no copies under any filter, `organization_ids[]` included.

What the parent key can read is the original activities. Drop the `organization_ids[]` filter to see them:

```bash
curl --fail-with-body -sS \
  "https://api.anthropic.com/v1/compliance/activities?limit=100" \
  -H "x-api-key: $ANTHROPIC_COMPLIANCE_ACCESS_KEY" \
  -H "anthropic-version: 2026-10-21"
```

The key needs the `read:compliance_activities` scope.